**What is `o-xxxxxxxxxx`? It shows up in the `customer-bucket-setup.yaml` a teammate committed for our Enterprise Frontier Safeguards bucket. Do I swap in our own org ID?**

No, and that file shouldn't be deployed at all. `o-xxxxxxxxxx` is a placeholder for Anthropic's AWS organization ID, not yours. It marks the read-only copy of the seven-role CloudFormation template that Anthropic publishes so people can review each role's full policy for an Enterprise Frontier Safeguards (EFS) customer-held Amazon S3 bucket. A setup built from that copy fails **Test setup**, and you shouldn't lift a trust policy out of it either, even though its header explains how to deploy. Run the file that the Claude Console provides in the **Connect storage** dialog box's Create in AWS step.